**Triage procedure: can this Claude agent request be counted in advance?**

An agent built on the Claude API assembles requests from many parts, and the token counting endpoint (`messages/count_tokens`) accepts slightly fewer of them than the Messages API does. Walk through the steps below before asking for a count.

**Step 1: inspect the tool list.** Client tools are countable, and so is the advisor tool. Any other server tool, such as code execution, tool search, web fetch or web search, leads to `invalid_request_error`. If one is present, go to step 4.

**Step 2: look for the MCP connector.** A request that uses it fails with the same error. Go to step 4.

**Step 3: check media sources.** Find every `image` and `document` block. When a block points to a `url` or a `file` source, the counter rejects it with `invalid_request_error`, although message creation would succeed. This case has a fix: load the image or PDF, encode it as base64, and put it in the block with a `base64` source. The request can then be counted.

**Step 4: measure after sending.** Requests with unsupported server tools or MCP servers have no pre-send count. Send them to the Messages API and record the `usage` object from the response, which states the tokens used.

**Reading the result.** Note whether the advisor tool was included. In that case the number reflects the executor's first sampling call and nothing beyond it, so label it that way in logs rather than treating it as the total for the whole task.